**I'm new to managing Claude Desktop. If I push a configuration change that needs a restart, do people get kicked out immediately?**

Not by default. They can keep working for 24 hours. The managed-configuration key `relaunchEnforcementHours`, shown in the app as "Configuration relaunch window", sets that number of hours. It is an integer from 0 to 336 with a default of 24, available since Claude Desktop 1.40609.0, and leaving it unset means 24 hours.

A value of `0` requires the restart at once, while `336` gives users the longest window. One exception applies: when an MDM (device management) profile that sets more than app-behavior keys first reaches a running app, the restart dialog can show with no countdown.